`Unknown command: /auto-mode-setup` can appear at the Claude Code prompt when you try the command that drafts auto mode environment entries. Check these causes:

* **First session after an install or upgrade**: start a new session. In some setups later sessions also start without the command.
* **Outdated version**: run `claude --version` in your shell and update if it's below your plan's minimum.
* **Telemetry off, third-party provider, or Claude apps gateway**: before v2.1.304, the command is unavailable in sessions where feature-flag fetching is off. Update to v2.1.304 or later.